**I've been doing SEO for years and a colleague mentioned the SEO Skills plugin by Surendran B. My impression is that it only handles Search Console performance reports and has nothing for redirects or headings. Is that right?**

No, its stated scope is wider than that. The listing for SEO Skills in the Claude plugin marketplace names seven areas of work: settled-window comparisons, striking-distance wins, CTR bleed audits (CTR is click-through rate), branded splits, cannibalization, 301 migrations, and H1 alignment. The last two are the ones you thought were missing, since a 301 is a permanent redirect and an H1 is a page's top-level heading. Search Console is part of the picture, as the listing describes the plugin as "9 SEO & Search Console skills for AI agents", and those seven topics are its own summary of what the skills cover.